**No extra field to fill in when completing a slow call**

To finish a call that it earlier marked as running, an application on the Claude Messages API sends a `tool_result` with the call's `tool_use_id`:

```json
{ "type": "tool_result", "tool_use_id": "toolu_04", "content": "Archive created" }
```

Nothing else is needed to identify the call. The API's own added text gives Claude a separate short label for it, which isn't the `id` and which the application never supplies or reads. That label is the async tools reference. It serves Claude only and can't establish that a result is genuine.